**Revax: tax research in the Claude marketplace**

Revax is an AI tax research assistant built for accountants and professional tax advisers. The Claude marketplace lists it as an MCP (Model Context Protocol) connection to Revax's tax research platform, with an "Add to Claude" option.

*Subject range.* According to its listing, Revax accepts any question about tax, accounting compliance or HMRC, the UK tax authority. The named subjects include taxes such as VAT, income tax, corporation tax, CGT (capital gains tax), IHT (inheritance tax) and stamp duty. They also include payroll and NIC (National Insurance contributions), R&D relief, self-assessment and tax procedure.

*Geographic range.* The listing's headline describes cited answers across 30+ jurisdictions. Within that figure, UK tax is the core coverage. Revax also supports additional jurisdictions, and those it names are Ireland, the US, Australia, Canada and New Zealand.

*Basis for answers.* Revax says that each answer is fully researched and rests on two bodies of material. One is authoritative sources, and the other is the knowledge base that belongs to the user's own firm. Answers carry citations to the underlying legislation, case law and guidance, so a reply on a subject such as corporation tax is meant to point back to the material behind it.